A developer at a robotics lab prefers not to take a server's word for a computed proof and points an off-the-shelf log client at Anthropic's API to work it out locally. That approach is supported by the Access Transparency transparency log (beta), which follows the C2SP tlog-tiles format. Hash tiles, static and cacheable blocks of the tree's hashes, are the primary interface, and the proof endpoints exist as a convenience.

Two requirements apply. The tlog-tiles client must support ECDSA note keys; one that does can compute both inclusion and consistency proofs from the tiles. A generic client also needs a thin wrapper that sends the `x-api-key` and `anthropic-version` headers. When the key belongs to a parent organization, the wrapper adds the `organization_id` parameter as well.